**Zoom Contact Center on Android: steps to set up a channel?**

There are four, in the order given by the Contact Center Android SDK lifecycle guide in the partner-built Zoom plugin (part of Anthropic's knowledge-work-plugins repository on GitHub). First, get the service from `ZoomCCInterface`. Second, build a `ZoomCCItem`, the object that carries the channel's settings. Third, pass that item to the service:

```
service.init(item)
```

Fourth, add one or more listeners. The guide treats these four steps as channel initialization, a stage that comes after the one-time startup in `Application.onCreate` and before the launch stage, where `fetchUI()` is called.